**Decision guide: choosing a spend cap approach in Claude Enterprise**

In Claude Enterprise, a group cap is a per-member limit that everyone in a group inherits, and a per-member override is one person's own limit. Which to adjust depends on how much usage history you have and on the shape of the group's work.

**Usage is genuinely unknown** (no history, new surfaces). Begin with tight caps and read each increase request as evidence of real need. Once the first month backs it up, re-base the group's cap to the observed usage. Approving small increments again and again is the pattern to avoid.

**The work is spiky.** A group with month-end analyses or seasonal load should get planned room. Give it a higher cap, or set overrides for the spike and remove them afterward. Either option replaces repeated emergency approvals.

**One person needs far more than their peers.** Use an override. An analyst who runs a heavy monthly data analysis job with Claude Code can get the room required without the cap rising for the entire group that contains them.

**The override list keeps growing.** Stop extending the exception list. A growing list signals that those members need a group of their own.

**The organization prepays usage credits.** This adds a constraint to every choice above. The organization ceiling, which no group cap or override can exceed, equals the remaining prepaid credit. If it reaches zero, usage pauses for the entire organization until more credits are added, so put the budget owner on every ceiling change.